**All citations verified, still `needs_revision`. How is that possible?**

Citation checks are only part of a rubric, and the other criteria can still fail. With Outcomes in Claude Managed Agents (beta), a grader agent gives a verdict on every criterion in your rubric. The Claude Cookbook's example run, an EV fast-charging research brief, shows this twice. On both passes, all six citations were live, matched their quotes and supported their claims. The first pass still returned `needs_revision` because demand charges had no $/kW figure or percentage of operating cost, and the operator's net loss was cited to a news article. The second returned it because the citation was an 8-K press-release exhibit instead of a 10-K or 10-Q. Read `explanation` on the `span.outcome_evaluation_end` event to find your unmet criterion.